**When an operator isn't allowed to pay for requests**

Some organizations that run Claude Platform OAuth apps can't pay for Claude API requests themselves, because Anthropic has limited them to billing customers through Linked billing (beta). For them, every request has to be billed to the customer with `bill_to` set to `"user_profile"`. A request with no `billing_policy` field would charge the operator, and so would one with `bill_to` set to `"self"`. The Claude API turns both away, and the error code that it returns is `linked_billing_required`.